**Claude Code status line says my last cache miss was `tools_changed`. Any way to see how big the change was?**

Yes. When `tools_changed` is among the causes, the `prompt_cache.last_miss_cause` object in the status line JSON gains two counts. `tools_added` is how many tools were added to the request, and `tools_removed` is how many were removed from it. Both come with the `tools_changed` cause, so give them a fallback for misses that had other causes. The object requires Claude Code v2.1.260 or later. A Bash script using `jq` can print them like this:

```bash
input=$(cat)
ADDED=$(echo "$input" | jq -r '.prompt_cache.last_miss_cause.tools_added // 0')
REMOVED=$(echo "$input" | jq -r '.prompt_cache.last_miss_cause.tools_removed // 0')
echo "tools +$ADDED -$REMOVED"
```